**Q: What does isolating a lookup in its own agent look like in Python?**

Anthropic's article "Building multi-agent systems: When and how to use them" (January 23, 2026) shows an example class, `OrderLookupAgent`, that makes its own `client.messages.create` call with its own messages list and an order-details tool, then returns only an extracted summary:

```python
from anthropic import Anthropic

client = Anthropic()

class OrderLookupAgent:
    def lookup_order(self, order_id: str) -> dict:
        # Separate agent with its own context
        messages = [
            {"role": "user", "content": f"Get essential details for order {order_id}"}
        ]
        response = client.messages.create(
            model="claude-sonnet-5-5",
            max_tokens=1024,
            messages=messages,
            tools=[get_order_details_tool]
        )
        # Returns only essential information
        return extract_summary(response)
```

A second example class, `SupportAgent`, calls it and injects the compact summary, order status and purchase date, into its own prompt instead of the full history:

```python
order_summary = OrderLookupAgent().lookup_order(order_id)
# Inject compact summary, not full context
context = f"Order {order_id}: {order_summary['status']}, purchased {order_summary['date']}"
```

The example uses `get_order_details_tool` and `extract_summary` without defining them.